A synchronous `requests.get(...)` call blocks, and for that reason the mcp-builder skill in anthropics/skills labels it the bad way to fetch data in a Python MCP server. The pattern its Python guide marks as good declares the function with `async def`, opens an httpx client in an `async with` block and awaits the request:

```python
async with httpx.AsyncClient() as client:
    response = await client.get(f"{API_URL}/resource/{resource_id}")
```

The rule covers I/O operations as well as network requests: the guide wants async/await for all of them.